**How a Claude Tag block entry reads its `methods` list**

A block entry is a domain entry in a Claude Tag Bundle whose `action` is `{"type": "block"}`. It refuses only the HTTP methods named in its `methods` field. Naming all seven accepted values (`GET`, `HEAD`, `POST`, `PUT`, `PATCH`, `DELETE`, `OPTIONS`) still leaves an unlisted method such as `PROPFIND` unblocked by that entry. With `methods` set to `null`, the entry covers every method:

```json
{"match": {"hosts": ["files.example.com"], "methods": null}, "action": {"type": "block"}}
```

Domain entries are managed through the Claude Tag API, which is in beta and limited to Claude Enterprise organizations.